**Why a single poll never waits a full second**

No individual poll by the SDK work poller in Claude Managed Agents (beta) can be set to wait 1,000 milliseconds or more for a self-hosted environment's work: the allowed wait runs from 1 to 999 milliseconds, and 999 is the default. You write no retry code for this, because the helper polls again by itself after each return. A check that does not block at all is requested with a null value (`None` in Python, `null` in TypeScript, `param.Null[int64]()` in Go). The setting behind all of this is `block_ms`, or `blockMs` in TypeScript and `BlockMs` in Go.